**Answering from ten thousand equipment manuals**

A farm-machinery dealer wants mechanics to ask repair questions and get answers grounded in the manufacturer's manuals. The developer has been copying passages into prompts by hand for each test question.

Automating that habit is retrieval augmented generation (RAG), a technique that combines information retrieval with language model generation. It happens at runtime, when a query arrives, and the order matters:

1. Relevant information is retrieved from an external knowledge base or document set, based on the input prompt.
2. That information is passed into the model's context window, its working memory, along with the original query.
3. The model uses the material to guide its output.

For the dealer, a question about a hydraulic leak triggers a search of the manuals, and the matching passages go to Claude through the Claude API together with the mechanic's wording.